**Your own server certificate** is the certificate option of a Claude Enterprise MCP tunnel that allows two key types for the certificate authority (CA). The CA key may be ECDSA, on the named curve P-256, P-384, or P-521, or it may be RSA of 2,048 bits or larger. This allowance is specific to the option, since **Your own CA** accepts ECDSA only.